**What can break the match besides the fields I set?**

*Our fallback credit retries pass through middleware before reaching the Claude API. The request objects look equal in the app, yet the API reports a mismatch with the refused request. Where would you look?*

Two places. First, the betas: one that's sent on only one of the two requests can fail the match, and the message reads the same as for a body difference. Log both `anthropic-beta` headers and send the same betas each time, `fallback-credit-2026-07-01` included.

Second, thinking blocks. Check whether the middleware or any other code removed them before the retry went out.

Key order and whitespace don't matter in this beta's comparison, so reformatted JSON isn't the culprit.